File references in an Agent Skills skill should be kept one level deep from `SKILL.md`, the file that holds the skill's metadata and instructions. Deeply nested reference chains should be avoided. A direct link from `SKILL.md` to a supporting file, written as a relative path from the skill root, fits the guideline:

```markdown
See [the reference guide](references/REFERENCE.md) for details.
```